An architecture firm's tool uploads floor plans, and an agent produces cost spreadsheets from them. The developer wants to clear out old jobs but worries about losing the uploaded plans and the shared agent setup.

Deleting a session in Claude Managed Agents (beta) permanently removes its record, events and associated sandbox. Memory stores, vaults, skills, environments and agents are independent resources, and session deletion doesn't affect them. Files uploaded through the Files API, such as the floor plans, are also unaffected.

The spreadsheets are the exposed part. Files that the session itself produced are scoped to it, and they are permanently deleted along with its filesystem. The cleanup job should download any spreadsheet worth keeping, then delete the session, which must not be `running`. With the Python SDK:

```python
client.beta.sessions.delete(session.id)
```

The plans and the agent remain available for later sessions.